**Auto-dropping the pre-restore database in a cleanup script**

*I'm scripting the end of a self-hosted Claude Managed Agents restore. Any reason not to drop the `_upgraded` database as the last line?*

A strong one: it still holds what clients wrote between the backup and the restore, and deleting it is permanent. Wait until you're sure nobody needs those records.

When that time comes on Kubernetes, connect to the `postgres` database as a database administrator and run:

```sql
DROP DATABASE <database>_upgraded;
```

On Docker Compose, run this in the old Compose directory:

```bash
docker compose exec -T postgres sh -c 'psql -U "$POSTGRES_USER" -d postgres -c "DROP DATABASE ${POSTGRES_DB}_upgraded"'
```